Working in a public repository means making the commit yourself, on a branch that isn't the default one, before asking Claude Code to prepare the pull request. From a terminal, your existing commits on that branch then get pushed, and a pull request is created unless one already exists. Uncommitted changes are left uncommitted, since the `/ship` command makes no commit of your changes in public repositories.